**When I answer a multiple-choice question in the bar prep skill from claude-for-legal, what do I get back besides right or wrong?**

You get a full breakdown. The `/law-student:bar-prep-questions` skill, part of the law-student plugin in Anthropic's claude-for-legal GitHub repository, tells Claude what to show after each question in MBE (Multistate Bar Examination) mode. First comes the correct answer, explained through the rule and its application. Each wrong choice then gets a note on what rule it tests and why it fails on these facts. A one-line takeaway follows. The template looks like this:

```markdown
**Correct: C**

**Why C:** [the rule + application]

**Why not A:** [what rule it's testing and why it's wrong here]
**Why not B:** [same]
**Why not D:** [same]

**Rule to remember:** [the one-line takeaway]
```